Parsing Anthropic settings files for a status page, the maintainer of a comic-book translation pipeline treats `version` as a number and as mandatory. Her parser fails on the quoted value in one file and on its absence in another.

Both files are valid. A profile, the named configuration read by the Claude SDK and the `ant` CLI, has a config file at `<config_dir>/configs/<profile>.json` and a credentials file at `<config_dir>/credentials/<profile>.json`. Each carries a top-level `version` field, which is a string in `major.minor` format:

```json
"version": "1.0"
```

The SDK writes the field automatically. A config authored by hand may omit it, and the SDK treats such a file as the current version. Her parser should read `version` as a string at the top level, outside the `authentication` block, and accept a hand-written config that lacks it.